**I've mapped my cells onto a reference with scArches and would love to see both sets on one plot. How is that done?**

The scArches guide in the scvi-tools skill of Anthropic's bio-research plugin builds a joint UMAP. Each model's latent representation goes into `obsm["X_scVI"]`, cells are tagged in `obs["source"]`, and the two objects are concatenated:

```python
adata_ref.obsm["X_scVI"] = reference_model.get_latent_representation()
adata_query.obsm["X_scVI"] = query_model.get_latent_representation()

adata_ref.obs["source"] = "reference"
adata_query.obs["source"] = "query"
adata_combined = sc.concat([adata_ref, adata_query])

sc.pp.neighbors(adata_combined, use_rep="X_scVI")
sc.tl.umap(adata_combined)
```

It then draws three `sc.pl.umap` panels side by side with matplotlib, colored by `source`, `cell_type` and `batch`. In this code `sc` is Scanpy, and `query_model` is the model fine-tuned on your cells.